# How to Prepare Tools and Charts for an earnings-analysis Report

The earnings-analysis skill, part of the earnings-reviewer agent plugin in Anthropic's financial-services GitHub repository, creates earnings updates on the quarterly results of companies already under coverage. These steps cover the tools, reference files and charts involved.

1. **Confirm the dependencies.** Chart generation requires Python with matplotlib, pandas and seaborn, and report creation requires the DOCX skill. The XLS skill, used for model updates, is optional because earnings updates do not require it.

2. **Locate the three reference files.** `references/workflow.md` has step-by-step procedures for Phases 1-5, covering data collection, analysis, chart generation and report creation. `references/report-structure.md` has page-by-page templates, table formats and formatting requirements for the DOCX report. `references/best-practices.md` has examples of good and bad headlines, tips, common mistakes and a quality checklist.

3. **Build the charts.** Phase 3, Chart Generation, allows 1-2 hours for 8-12 charts about quarterly trends and what's new. Three subjects track quarters over time: revenue progression, EPS (earnings per share) progression and margin trends. The other five are revenue by segment or geography, key operating metrics, a beat/miss summary of results against estimates, estimate revisions and valuation charts. Chart specifications are in `references/workflow.md`.

4. **Assemble the deliverable.** The 8-12 charts are embedded in the primary deliverable, a DOCX report of 8-12 pages, alongside 1-3 summary tables and a complete sources section with clickable hyperlinks. An XLS model update can be added as an optional deliverable.